At a regional sales firm, an operations analyst wants a nightly server job that lists each rep's Zoom meetings, gathers the recordings and pulls reports. Nobody will join a call through it; it only manages data from the server.

In the partner-built Zoom plugin for Claude, found in Anthropic's knowledge-work-plugins repository, the Query Routing Playbook of the `zoom-general` skill sends this kind of request to `zoom-rest-api`. The matching signal is API operations on meetings, users, recordings and reports, and the reason given is "Server-side Zoom resource management".

`zoom-rest-api` is also one of the three primary runtime/API skills from which the playbook's sequencing selects one, alongside `zoom-meeting-sdk` and `zoom-video-sdk`. The analyst's chain would start with `zoom-general`, add `zoom-oauth` if protected resource access is required, and then take `zoom-rest-api` as its primary skill.